Reviewing code for a cached, resumable turn on Claude Models on Google Cloud (Google managed) includes checking that the token limit never moves between requests. What to search for depends on the language: `.maxTokens()` in Java, `maxTokens` in PHP, and `MaxTokens` in Go, which is also the C# form. The fixed-value rule holds for the Python, Go, Java, and PHP SDKs when prompt caching is combined with Resumable Messages (beta). Each of those spellings refers to the same request setting, `max_tokens`.